An engineering lead has to tell her director how long a team might need to size up a newly released model and what to measure afterward. Descript, which builds the video editing agent Underlord, offers a data point. Claude Opus 4.6 was its fastest model integration to that point, taking half a day from release to understanding the model's strengths and weaknesses. When the Descript case study was published on claude.com, the team was focused on multi-turn success metrics. That meant moving beyond single-query evaluations to understand how well the agent performs across entire collaborative editing sessions.